A florist marketplace moves its gift-message agent from one internal relay to another, and the developer changes only the format line, keeping the old address pattern. On a self-hosted Claude Managed Agents server, the format decides what `inference.gateway.url` has to look like, so the two lines change together.

* `bedrock-invoke`: an `https://` URL that contains `{model}`, the placeholder for the model ID, and ends in `/invoke`, such as `"https://llm-gateway.example.com/v1/model/{model}/invoke"`.
* `vertex-raw-predict`: the gateway's `rawPredict` route, which must end in `/{model}:rawPredict`.
* `anthropic-messages`: the whole URL of the gateway's Messages route, without `{model}`, such as `"https://llm-gateway.example.com/v1/messages"`.

Going from `bedrock-invoke` to `anthropic-messages` therefore means dropping both the placeholder and the `/invoke` ending. All three formats apply when `inference.provider` is `gateway`.